# Timeline of a Zapier build, from catalog search to first real data

This sequence follows `use-zapier.md`, the Zapier reference of the build-connector skill in Anthropic's Small Business plugin. It begins once Claude is authenticated to the Zapier MCP server, which exposes an app's actions as tools.

**First, search the catalog.** `discover_zapier_actions` searches Zapier's app catalog, with `app` as a free-text query. The `selected_api` identifier it returns is used verbatim in later calls.

**Second, connect the owner's account.** `manage_zapier_connections` connects a new account and can also set the app's default connection. `list_zapier_connections` lists the accounts the owner has connected for that app. Neither tool is documented in `docs.zapier.com/mcp/how-tools-work.md`, the reference notes, although this stage depends on both.

**Third, enable and trim.** `enable_zapier_action` turns on an action, using the `selected_api` from the catalog search. `disable_zapier_action` removes actions, and this trim follows every enable so that the live list matches the approved scope.

**Fourth, fetch the schema.** Claude calls `inspect_zapier_actions` with the `tool_name` of the chosen read action to obtain its exact parameter schema.

**Fifth, test on the owner's actual use case.** Claude runs `execute_zapier_read_action`, shows the real data it pulled and asks the owner whether it is correct. According to the reference, this is the only way to confirm that the connection reads the owner's actual data and that nothing quietly went unmapped.